A surveying company's agent traces plot boundaries in mapping software on a very large display. Short sessions go through, yet the developer has heard that the rules tighten as captures accumulate and wants to avoid a failure midway.

The threshold is 20 images. Once a Claude API request holds more than 20, a stricter limit applies to the width and height of each image in it. A loop using Claude's computer use tool crosses that line quickly. Screenshots of 1920x1080 or smaller fit the stricter limit and need no change.

If the surveyor's captures exceed it, they should be resized before they are sent for the first time. Where the loop prunes, meaning it removes older screenshots, another route is to prune often enough that a request never carries more than 20 images. Pruning is best avoided on models with preserved thinking, because it invalidates later thinking.